`stop_reason: "refusal"` does not occur on Claude Mythos 5, because that model ran no safety classifiers. It must be handled on Claude Mythos 5.1, which runs safeguards that depend on the access program. The line of succession goes from the invitation-only `claude-mythos-preview` to Claude Mythos 5 (`claude-mythos-5`) and then to Claude Mythos 5.1 (`claude-mythos-5-1`).